The Claude Messages API accepts a conversation and replies with Claude's next message. A tool call changes how many round trips an answer needs: when Claude decides to use a tool, one answer takes two requests. The first response contains the call, and the developer's own code assembles the second request out of that first response.